**Removing a domain from a Claude for Government tenant**

How a domain comes off a Claude for Government tenant depends on whether it has been verified. For a verified domain, the agency has to contact Anthropic to have it removed. For a domain that was claimed but never verified, such as one entered with a typo, a tenant administrator can handle it directly by clicking **Withdraw** beside the claim.